**Delete User Profile on Claude Platform on AWS**

Delete User Profile, the Claude API's beta endpoint for removing a user profile, is reached on Claude Platform on AWS through the regional host `aws-external-anthropic.$AWS_REGION.api.aws`. The curl command signs the request with AWS SigV4 using `--aws-sigv4` and `--user`, sends a session token in `x-amz-security-token`, and names the workspace in `anthropic-workspace-id`. Stop sending the profile's ID before deleting it.

```bash
curl https://aws-external-anthropic.$AWS_REGION.api.aws/v1/user_profiles/$USER_PROFILE_ID \
    -X DELETE \
    -H 'anthropic-version: 2026-10-21' \
    --aws-sigv4 "aws:amz:$AWS_REGION:aws-external-anthropic" \
    --user "$AWS_ACCESS_KEY_ID:$AWS_SECRET_ACCESS_KEY" \
    -H "x-amz-security-token: $AWS_SESSION_TOKEN" \
    -H "anthropic-workspace-id: $ANTHROPIC_AWS_WORKSPACE_ID"
```